Token and region travel together in a single object when the Anthropic Go or C# SDK receives a bearer token in code, in place of AWS credentials, for Claude on Amazon Bedrock (`bedrock-runtime`). Go first wraps the string with `bedrock.NewStaticBearerTokenProvider` and stores the result in an `aws.Config`:

```go
client := anthropic.NewClient(bedrock.WithConfig(aws.Config{
	Region:                  "us-west-2",
	BearerAuthTokenProvider: bedrock.NewStaticBearerTokenProvider("your-bearer-token"),
}))
```

C# assigns the string directly to a `BearerToken` property, and the type that holds it is `AnthropicBedrockApiTokenCredentials`:

```csharp
var credentials = new AnthropicBedrockApiTokenCredentials
{
    BearerToken = "your-bearer-token",
    Region = "us-west-2",
};
var client = new AnthropicBedrockClient(credentials);
```